**A dashboard number that never leaves zero**

Devon, a site reliability engineer at a game studio, wants to see how many Claude Code sessions have finished loading and are waiting with no work. He can watch sessions sit in exactly that state, yet the `ready_idle_sessions` metric reads `0` all day.

The studio runs its sessions in a self-hosted environment, a public beta for Team and Enterprise plans in which a runner process on the company's own hosts executes them. Devon's wrapper script, which the runner launches in place of the Claude Code binary, builds a fresh environment for the child process. That drops `CLAUDE_RUNNER_REPORT_READY_IDLE`, which the runner sets to `1` so that the child reports when its session has loaded with nothing to run. Devon needs to copy the variable into the rebuilt environment. He should also confirm that runner and child are both at v2.1.337 or later, which the variable requires.